**Exercises with solutions: does it fit in Claude Opus 5?**

**1. A publisher wants to load a 650,000-word series into one Claude Opus 5 request.**
It is unlikely to fit. The model's context window is 1M tokens, which holds roughly 555k words or 2.5M Unicode characters on the current tokenizer. That tokenizer arrived with Claude Opus 4.7; models before it fit about 750k words into 1M tokens, so an estimate based on those models would wrongly approve the request.

**2. The books include scanned illustrations. Can the model look at them, and can it draw new ones?**
It can do the first only. Claude Opus 5 accepts text and images and returns text.

**3. An editor asks how many words a 200k-token context represents.**
The rough equivalent is 150k words.

**4. A single response must run to 200K tokens.**
The synchronous Messages API stops short of that, because Claude Opus 5's max output there is 128K tokens. The Message Batches API allows up to 300K output tokens when the `output-300k-2026-03-24` beta header is sent, so the job belongs in a batch with that header.

**5. Which other models could take the same job under that beta header?**
Besides Claude Opus 5, the 300k batch output limit covers Claude Opus 5.5, Opus 4.8, Opus 4.7 and Opus 4.6; Claude Sonnet 5.5, Sonnet 5 and Sonnet 4.6; and Claude Haiku 5.5.